**Handover memo: running the Compliance API in a linked Claude Console organization**

To the next administrator: our organization is a linked Claude Console organization with Enterprise Frontier Safeguards, under a parent organization. Two 400 responses from the Claude Compliance API concern the organization's setup and not the request's parameters. Both have the type `invalid_request_error`.

The first reads "Compliance API is not enabled for this organization". Do not replace the key for this one, since the key is valid. The API is simply not enabled for the key's organization or its parent, and the remedy is to enable it and resend. In general, every endpoint answers this way until the API is on, and again whenever an administrator turns it off. Organizations like ours are the exception: while the parent's Compliance API is off, certain endpoints, not all of them, keep working for us.

The second is identified by `error.details.error_code` being `api_key_not_restricted_to_organization`, and its text is:

```text
The Compliance API is on for this organization and off for its parent organization, and this key is not restricted to this organization. Create a new key restricted to this organization.
```

Here the key's age is the cause. A key made in a linked organization with Enterprise Frontier Safeguards before the Compliance API turned on for that organization alone can cover every organization under the parent, so it gets this error. Create a new Console Admin API key inside our organization and resend the request with it. The replacement is restricted to our organization.

When a colleague reports a 400, ask for the error code first. Its value tells you whether a new key is the task.